Rafael changed some logic in the Anthropic SDK for Python, and several tests now fail because their recorded expected values are out of date. He doesn't want to retype each one.

Some tests in anthropics/anthropic-sdk-python use `inline-snapshot`, and CONTRIBUTING.md explains how to update those snapshots after making changes. He reruns the tests with two options:

```bash
./scripts/test --inline-snapshot=fix -n0
```

The `--inline-snapshot=fix` option updates the snapshots. The `-n0` option disables parallel execution, and it is not optional here: `inline-snapshot` is incompatible with pytest-xdist, so parallel execution must be turned off whenever the `--inline-snapshot` option is used. Rafael keeps both flags together each time he refreshes the values.